Jonas is building a reminder bot for his school district's technology office. It should display the dates attached to an invitation to their Anthropic organization, but his draft parser assumes that dates arrive as integer counts of seconds.

He is calling the Claude API's Get Invite endpoint, `GET /v1/organizations/invites/{invite_id}`, which retrieves one invite by ID. In its example response, `accepted_at`, `expires_at` and `invited_at` are timestamp strings:

```json
{
  "accepted_at": "2019-12-27T18:11:19.117Z",
  "expires_at": "2024-11-20T23:58:27.427722Z",
  "invited_at": "2024-10-30T23:58:27.427722Z"
}
```

These three fields are excerpted from the full response. Jonas changes the bot to parse each value as a date-time string. The example values carry different numbers of fractional-second digits, three in `accepted_at` and six in the other two, so he picks a parser that accepts both.